Two time bounds, roughly 5 minutes in normal operation and 1 hour during an outage of Anthropic's token check, tell you how long old connections can outlast a leak response on a Claude Enterprise MCP tunnel. They apply to connections that a connect token had open when an Owner revoked it. Neither bound gives the token extra time to start fresh connections, because a revoked connect token can't open new ones at all.